Outbound traffic from a hotel's housekeeping scheduler passes through an allowlist with one Claude entry, `auth.claude.com`. Staff approve the login and tokens arrive, but the server can't download the keys to verify them.

Signing in with Claude (beta) spans two hosts, and the allowlist needs both.

On `identity.anthropic.com`:
- Issuer: `https://identity.anthropic.com/users`
- Discovery document: `https://identity.anthropic.com/users/.well-known/openid-configuration`
- Key set: `https://identity.anthropic.com/users/jwks.json`

On `auth.claude.com`:
- Authorization: `https://auth.claude.com/oauth/authorize`
- Pushed authorization requests: `https://auth.claude.com/v1/oauth/par`
- Tokens: `https://auth.claude.com/v1/oauth/token`

The discovery document might not list every endpoint that the scheduler needs. For a missing one, the general OAuth endpoint URLs that sign-in shares with Linked billing apply.